Three production tools shipped in six months, all with Claude Code: that is the result reported in the description of one Code with Claude session. The person said to have shipped them was a professor of cognitive science whose research in expertise, decision-making and learning spanned 20 years. The session whose description makes this claim is titled "What happens when domain experts can finally build".